Adapting content for multiple channels, analyzing media, identifying trends, building content strategy, and generating a tone of voice and keeping it consistent are content tasks that TRY gives to Claude. On the strategy side, the Norwegian advertising group has Claude enhance creative briefs, test and refine concepts, and analyze markets and competitors. For developing client strategy, Anthropic's Claude Enterprise case study describes Claude's role at TRY as a "strategic AI sparring partner."